A null in place of the detailed cost breakdown for an asset-wallet pair in TRES Finance signals that cost basis was not calculated for it. That breakdown is the nested `costBasis` object on each `assetBalance` row. For headline numbers there is no need to open it, because the tres-cost-basis skill points to two shortcuts at the top level of the row. Total realized profit and loss (P&L) is in `totalProfitLoss`, and the pair's total cost basis is in `assetFifoCostBasis`.

```graphql
calculatedBalance
assetFifoCostBasis
totalProfitLoss
```